Moving a Claude workload on Google Cloud's Agent Platform from a covered endpoint to batch prediction takes it out of coverage. The same happens when a team switches to a model or endpoint that does not appear in the setup guide from its Anthropic account team. These are the coverage limits of Enterprise Frontier Safeguards (EFS), the beta feature under which the customer's Cloud Storage buckets hold encrypted copies of covered prompts and responses.